GDPR in Europe and the industry-specific rules of healthcare and financial services are examples of regulations that enterprise AI use may have to satisfy. Making sure those requirements are met in every relevant jurisdiction falls to one particular part of an AI governance framework. Anthropic's Enterprise AI Transformation Guide labels that part compliance protocols and lists it with access controls, usage guidelines, and quality standards.